**Q: I want to invite my editor to a Claude artifact, but I only have her work email, and I think her Claude login is a personal address. Will it still work? Can I check whether she has an account?**

It will work. With email invitations (beta on Pro, Max, Ultra, Team and Enterprise plans), the invitee needs a Claude account to accept, and she can use her existing account even if it's under a different email address from the one you invited. You can't check through Claude, though: Claude doesn't tell the inviter whether or not the invited person has an account. Ask her directly if you need to know.